**`tools/call` over MCP Streamable HTTP**

`tools/call` is the JSON-RPC method that invokes a tool in the Model Context Protocol (MCP). Over the Streamable HTTP transport, revision 2026-07-28, it travels as a POST to the MCP endpoint, here `/mcp`. The `params` object holds the tool's `name`, its `arguments`, and a `_meta` object with the protocol version, client info and client capabilities. This request calls `get_weather`:

```http
POST /mcp HTTP/1.1
Host: example.com
Content-Type: application/json
Accept: application/json, text/event-stream
MCP-Protocol-Version: 2026-07-28
Mcp-Method: tools/call
Mcp-Name: get_weather

{
  "jsonrpc": "2.0",
  "id": 1,
  "method": "tools/call",
  "params": {
    "name": "get_weather",
    "arguments": {
      "location": "Seattle, WA"
    },
    "_meta": {
      "io.modelcontextprotocol/protocolVersion": "2026-07-28",
      "io.modelcontextprotocol/clientInfo": {
        "name": "ExampleClient",
        "version": "1.0.0"
      },
      "io.modelcontextprotocol/clientCapabilities": {}
    }
  }
}
```